After the SonarQube plugin from SonarSource is installed from the Claude plugin marketplace, some setup remains: the CLI has to be installed, the user has to authenticate, and the MCP Server and hooks have to be wired up. A single slash command guides the user through all of these steps:

```
/sonarqube:integrate
```